**An existing project has data sharing on: how to prepare it for EFS**

If Google's data retention or data sharing is on for a Claude model in a linked project, switch both off before turning on Enterprise Frontier Safeguards (EFS, beta). Cyber Verification Program users check with their account team before doing so. A single request handles both settings for one model. Authenticate with a bearer token from `gcloud auth print-access-token` and send this JSON body:

```json
{
  "publisherModelConfig": {
    "claudeFeatureConfig": {"advancedAiEnabled": false},
    "dataSharingEnabledProvider": "MODEL_PROVIDER_UNSPECIFIED"
  },
  "updateMask": "claudeFeatureConfig.advancedAiEnabled,dataSharingEnabledProvider"
}
```

The destination is Google Cloud's `setPublisherModelConfig` method:

```text
https://HOST/v1beta1/projects/PROJECT_ID/locations/LOCATION/publishers/anthropic/models/MODEL:setPublisherModelConfig
```